Every earnings season, equity analyst Kenji exports figures from his firm's data subscriptions, cleans them up, and uploads the files to Claude before any real analysis begins. He has also been inventing his own prompts by trial and error, unsure what works well for this kind of research.

Claude for Financial Services is the industry solution aimed at his work. It offers market data connectors, which are integrations linking Claude to data providers, for FactSet, S&P Global, Moody's, Morningstar, PitchBook, LSEG, Aiera and Daloopa. It also includes getting-started material, workflows, prompting strategies and skills, which are reusable instruction sets that teach Claude specialized workflows and domain expertise. Kenji should compare those eight providers with the ones his firm uses and ask his Claude Enterprise administrator about the matching connectors.